**Telling Anthropic Interviewer apart from Anthropic's automated AI analysis tool**

Two Anthropic tools both help the company learn from people who use Claude, and they are easy to confuse. One is Anthropic Interviewer. The other is Anthropic's automated AI analysis tool. The questions below help decide which one a description refers to.

*Does the tool ask a person questions and collect responses?* That describes Anthropic Interviewer, a research survey tool powered by Claude. It conducts user research interviews that are detailed, automatic and run at scale.

*Does the tool look for patterns within conversations with Claude?* That describes the automated AI analysis tool. Its material is conversations with Claude, and its work is analyzing the patterns inside them.

*How do the two relate?* Anthropic built Anthropic Interviewer to complement tools like the automated AI analysis tool. One works from interview responses and the other works from patterns in conversations, so each draws on a different kind of material.

*What does Anthropic do with the interview responses?* They help Anthropic understand the wants and needs of its users. They also give Anthropic data for analyzing the societal and economic impacts of AI.

As a quick test, consider two sentences. "Claude interviewed me as part of an Anthropic research survey" points to Anthropic Interviewer. "Anthropic analyzed patterns within conversations with Claude" points to the automated AI analysis tool.